The Orla Finance Ai Recipes plugin, a set of finance skills on the Claude marketplace, carries a stated limit on what those skills do. Its listing says: "No skill moves money or sends anything without your yes." The statement covers every skill in the plugin and names two kinds of action, moving money and sending anything, both of which wait for the user's agreement.